A woodworking-plans chatbot opens each session with a lengthy tool-and-lumber inventory, then gets into joinery. The developer wants the inventory exchange condensed and the joinery exchange untouched.

On-demand compaction on the Claude API (beta) summarizes the messages it receives, so the Python request sends only the first two:

```python
MODEL = "claude-fable-5-1"
BETAS = ["compact-2026-09-04", "thinking-binding-controls-2026-08-01"]
SYSTEM = "You help plan woodworking projects."
THINKING = {
    "type": "adaptive",
    "block_binding": {"prefix_mismatch_behavior": "error"},
}

summary = client.beta.messages.create(
    model=MODEL,
    max_tokens=16000,
    system=SYSTEM,
    betas=BETAS,
    thinking=THINKING,
    messages=history[:2],
    compaction={"type": "summarize"},
)
if summary.stop_reason != "compaction":
    raise SystemExit(f"No summary: {summary.stop_reason}")
```

The slice `history[:2]` is the oldest user message and Claude's reply. The later turn stays out and becomes a kept turn. Any `stop_reason` other than `"compaction"` means no summary came back. `SYSTEM` must match the earlier requests for the kept thinking to stay valid.